**Project ideas for Claude's text editor tool**

*Hackathon this weekend! My team wants Claude to actually change files rather than just suggest changes. Which feature is that, and what could we make with it?*

Use the text editor tool (`str_replace_based_edit_tool`) through the Messages API. It lets Claude work directly with your code base, which supports workflows from debugging to automated documentation. Some directions:

- Build it into an IDE or another development tool.
- Make a code review system in which Claude reviews code and makes the improvements.
- Create a debugging assistant that diagnoses and fixes issues.
- Convert files from one format to another.
- Set up a workflow that documents code automatically.

The tool runs client-side, so your application carries out the commands. Back up files before edits and verify changes afterward by running tests.